**The `Wef` folder and Claude Office add-in history**

`Wef` is the Windows folder that administrators delete to clear the Office add-in cache, and the Claude Office add-in's storage lives inside it. Following the advice to "delete the Wef folder" therefore removes chat history too, so the data should be exported first with the scripts in Anthropic's `claude-for-msft-365-install` plugin. On macOS the cache and the add-in's storage are separate trees, and clearing the cache is harmless.